An operations lead at a language-learning company, Svetlana, has taken over the brand's AI visibility tracking from a colleague. She is less concerned with the results than with the machinery: seeing whether a job has finished, stopping one, viewing the timetable, and looking things up in the documentation.

OpenLens, a Claude marketplace plugin that measures how a brand appears in AI-generated answers, lists tools in each of those areas. For runs there are `get_run_status` and `cancel_run`, along with `get_readiness_run` and `get_ai_index_coverage_run`. The schedule tool is `get_schedule`. Content audits have a pair, `get_content_audit_status` and `get_content_audit_results`. A `docs_search` tool is listed as well.

Once OpenLens is connected to Claude, the names that match Svetlana's four needs are `get_run_status`, `cancel_run`, `get_schedule`, and `docs_search`.